Finding out which Zoom Revenue Accelerator API endpoints exist and learning how to orchestrate them are separate jobs in the rest-api skill of the Zoom plugin for Claude. Orchestration patterns belong to the `../examples/` folder, which should not be relied on as the canonical place for path names. Discovery and inventory belong to a file whose methods and paths were generated from Zoom API Hub's official `paths` object, namely `revenue-accelerator.md`.